**Q: I often leave Claude Code working on my desktop machine and then head out. Is there a way to nudge it along from my phone without moving the whole thing to the cloud?**

Use Remote Control. With this Claude Code feature, Claude stays on your own machine, in the CLI, Desktop, or VS Code, while you start or drive the session from claude.ai/code or the Claude mobile app.

To set it up, run either of these:

```
claude remote-control
```

```
/remote-control
```

Remote Control is best for exactly your case, steering work that's already in progress from a second device.